**Thirty seconds are up and the build is still running**

An application gave a build command from the Claude API bash tool (`bash_20250124`) a 30-second deadline, and the time has run out. Ending only the visible command is not enough: the shell and all processes the command launched must be stopped. A fresh session then replaces the old one. Finally, Claude is told what happened through an error `tool_result` in a `user` message:

```json
{"role": "user", "content": [{"type": "tool_result", "tool_use_id": "toolu_01A09q90qw90lq917835lq9", "content": "Error: command did not finish within 30 seconds", "is_error": true}]}
```